# How to set up fonts and tokens for a Claude for Manufacturing artifact

These steps follow `shared/artifact-style.md`, the style guide for HTML pages produced by the Claude for Manufacturing plugin.

**Step 1: load the fonts.** Take them from Google Fonts, which the guide identifies as the only host the artifact sandbox allows. IBM Plex Sans Condensed fills `--font-display`, IBM Plex Sans fills `--font-body`, and IBM Plex Mono fills `--font-mono`.

```html
<link rel="preconnect" href="https://fonts.googleapis.com">
<link href="https://fonts.googleapis.com/css2?family=IBM+Plex+Sans+Condensed:wght@500;600&family=IBM+Plex+Sans:wght@400;500;600&family=IBM+Plex+Mono:wght@500&display=swap" rel="stylesheet">
```

**Step 2: declare the light tokens on `:root`.** A token is a CSS custom property holding a color or font. These six set text, surfaces, borders and accent:

```css
:root {
  --ink: #1A1D21;          /* primary text, graphite */
  --paper: #F2F3F5;        /* page background, cool grey */
  --paper-raised: #FFFFFF; /* card surfaces sitting on --paper */
  --line: #D6D9DD;         /* hairline borders and rules */
  --accent: #1F5C8B;       /* primary accent, drawing blue */
  --accent-soft: #E4EDF4;  /* accent tint for pills and highlights */
}
```

**Step 3: declare the dark palette twice.** The same dark values go under a media query and under an attribute selector. Three of them are shown in each block:

```css
@media (prefers-color-scheme: dark) {
  :root:not([data-theme="light"]) {
    --ink: #E8EAEC;
    --paper: #15181B;
    --accent: #6BA8D4;
  }
}

:root[data-theme="dark"] {
  --ink: #E8EAEC;
  --paper: #15181B;
  --accent: #6BA8D4;
}
```

The full blocks also redefine `--paper-raised`, `--line`, `--accent-soft` and the semantic colors.

**Step 4: refer to tokens in components.** A component never contains a literal hex value. It points at a token, as the guide's panel does:

```css
.panel {
  background: var(--paper-raised);
  border: 1px solid var(--line);
  border-radius: 4px;
  padding: 1.5rem;
}
```

Since each color and font lives in a custom property, overriding the values at one point recolors the entire page correctly.